Sasha wants her TypeScript agent's transcripts to live in Postgres and nowhere else. She attaches a store to her Claude Agent SDK query and switches off local saving, and the program throws before doing any work:

```typescript
options: { sessionStore: store, persistSession: false } // throws at startup
```

The two options cannot be combined. A `SessionStore` is a mirror: the Claude Code subprocess writes entries to local disk, and the SDK forwards them to the store's `append()`. Setting `persistSession: false` disables those local writes, so the mirror would have nothing to be built from, and the TypeScript Agent SDK throws at startup. Sasha removes `persistSession: false`. To avoid leaving a fresh session's transcript on disk, she sets `CLAUDE_CONFIG_DIR` in `options.env` to a new, private temp directory, spreads `process.env` into `env`, and authenticates with `ANTHROPIC_API_KEY`. A colleague using the Python SDK cannot hit this error, because Python has no equivalent option.